After wiring up a script to fill in an MCP server's project-key form, Fatima wants proof that it works before she shares it with her team. The whole point is that nothing shows on screen, so she is unsure where to look.

Her script is a Claude Code Elicitation hook, which runs when an MCP server requests user input mid-task and can answer in the user's place. To confirm it, she starts Claude Code in debug mode:

```bash
claude --debug
```

She then gives Claude a task that makes the MCP server ask its question. Two signs show that the hook answered. First, no dialog appears. Second, the debug log has a line that contains both `Elicitation resolved by hook:` and `accept`, the action a hook returns when it answers for the user.